The migration of a news-headline classifier to a current Claude model finished quickly: the first low-effort configurations cleared the required score. Then the editor-in-chief asked what the best available setup would have scored, and the engineering team had no figure.

The gap is built into the method. A cost walk steps through model-tier and effort combinations looking for the cheapest one that passes, and by construction it never runs the expensive corner, the top tier at high effort. An early pass therefore leaves the quality ceiling unmeasured. Teams usually want that number once. The fix is a single quality-reference cell, run outside the cost walk and declared as such in the plan. It can be the top tier at high effort or the frontier tier above the grid at low effort, and a tight budget justifies skipping it.